**`process_user_input` and the last content block**

`process_user_input` picks its path by examining the final block of Claude's response. In Anthropic's Python customer support chatbot for the Claude API, a final block of type `"tool_use"` (Claude's request to run a tool) leads the method to execute the tool and send a follow-up request. Any other type leads it to return the text of the first `"text"` block.

```python
if response_message.content[-1].type == "tool_use":
    tool_use = response_message.content[-1]
    # run the tool, record the result, make the follow-up call, return its text

text_block = next(
    (block for block in response_message.content if block.type == "text"), None
)
```